The setting **Allow API keys to perform sensitive actions** carries a risk in a Claude Console organization that can last longer than the leaked key does. With it on, a person who finds a Console Admin API key can call the Admin API's sensitive requests, including sending an invitation. They could invite themselves as an admin. Deleting the key afterward takes away that credential but does not remove them, so they stay in the organization.